**Worked example: taking a pull request through Code Review**

Dana opens a pull request in a GitHub repository where her Claude organization has turned on the managed Code Review service. Claude posts two findings in `src/auth/session.ts`: an Important one (a bug to fix before merging) about token refresh racing with logout, and a Nit (a minor issue) saying `parseExpiry` silently returns 0 on malformed input.

The review recorded its reasoning for the race, so the comment has a collapsed **Why this was flagged** section. Dana expands it, reads why Claude raised the issue and how it verified it, and agrees.

PR Steward is on this pull request and can push its own fix for an Important finding, so she pulls the branch before editing. No fix has arrived, so she changes the code and pushes.

She disagrees with the nit and replies to the comment with her reasons. That thread stays open.

To request a new review, she writes a top-level pull request comment:

```text
@claude review
```

The new review judges the race fixed and resolves that thread. It also reads her reply on the nit. It could post one follow-up reply or resolve the thread, and here it resolves it.

Later Dana merges the base branch in cleanly and pushes. The **Claude Code Review** check run is now titled **Code review skipped — no new changes**. Code Review kept the earlier result, and no Important finding from that review is open, so she doesn't need another review.